A nightly job at a parking-management software company reads encryption key identifiers from a spreadsheet that clients edit, then passes each one to Anthropic's command-line tool. Nothing inspects the cells first.

This matters when adding a customer's key for Enterprise Frontier Safeguards (EFS) through the Claude Platform Admin API. The `ant` CLI reads a value such as `@.env` as a file name and sends the contents of that file, so a client-supplied cell could transmit a local file. The safeguard is to accept only letters, digits, `:`, `/`, `.`, `-` and `_`, and to reject everything else. In Python:

```python
import re

def is_acceptable(value):
    return re.fullmatch(r"[A-Za-z0-9:/._-]+", value) is not None
```

The check covers characters only. The job's owner still confirms that the AWS account, Google Cloud project or Azure tenant belongs to the customer.